Adding content to a translation job, taking content out of it, authorizing the work and looking back over the job's history can all be done from an AI assistant. So can creating a job in the first place and monitoring it afterward. The tool that provides these job functions for the Smartling translation management platform is the Smartling MCP server, as described in its Claude plugin marketplace listing.